**Sorting Claude API outcomes before deciding on a retry**

An orchestrator that runs an agent and several subagents on `claude-opus-5-6` needs to classify each outcome first. The HTTP status and `stop_reason` together are enough to identify a classifier's refusal.

| What came back | Meaning | Does fallback to another model trigger? |
| --- | --- | --- |
| 400 | Can be a rejection by input or copyright validation | No |
| 429, 529, or 500 | Rate limit, overload, or server error | No |
| 200 with ordinary text that declines | Claude declined in its own words | No |
| 200 with `stop_reason: "refusal"` | A safety classifier declined | Yes, but server-side fallback doesn't retry an excluded category |

*Is `stop_details` a shortcut to the last row?* Only when Resumable Messages is off, because then `stop_details` is `null` for each stop reason besides `refusal`. With Resumable Messages on, the object is present on all responses and its `type` mirrors `stop_reason`. A presence check would then put every successful answer in the refusal row, whereas `stop_reason` works in both configurations.

*What should the retry counter attach to?* The individual request. Suppose a user asks one question, the agent delegates to three subagents, and two of them are refused along with the agent's own call. That one user turn has produced three refusals, so each request needs a budget of its own.

*What about message threads?* After a refusal, the affected conversation continues in another thread, which the SDK's thread helper starts without extra code. A declined summary is the exception.